`CLAUDE.md`, the contributor guide of the anthropic-sdk-typescript repository, forbids hiding imports from bundlers with `webpackIgnore` comments, variable specifiers, or `eval`. It also forbids referencing `process` at module scope unless one of these guards covers it:

```
typeof process
globalThis.process?.
```

Environment variables are read with `readEnv`, not `process.env`. Outside Node-only modules, code uses `src/internal/utils/base64.ts` and `uuid4()`, not `Buffer` or `require`.